**Changing directories without losing a Claude Code conversation**

Suppose a Claude Code session began in one folder and the work now belongs in another, but the discussion so far is still needed. The session can be moved to the new working directory with its conversation intact by running `/cd <path>`. While you type a partial path after the command, Claude Code suggests directories that match, and the `Tab` key fills in the one you accept.